# Timeline of a scheduled Zoom meeting and its webhook events

This sequence arranges the events and code from the meeting-lifecycle example of the partner-built Zoom plugin (rest-api skill, anthropics/knowledge-work-plugins) along the life of one meeting.

**Creation.** The example's `MeetingManager` class builds a scheduled meeting, `type: 2`, lasting 60 minutes unless another duration is passed:

```javascript
async createScheduledMeeting(topic, startTime, duration = 60) {
  const meetingData = {
    topic,
    type: 2,
    start_time: startTime,
    duration,
    settings: {
      join_before_host: false,
      waiting_room: true,
      auto_recording: 'cloud'
    }
  };

  const meeting = await this.createMeeting(meetingData);
  console.log(`Created meeting: ${meeting.id}`);

  return meeting;
}
```

The matching webhook event is `meeting.created`.

**Before the start.** A change to the meeting's details fires `meeting.updated`. If the meeting is deleted instead, the event is `meeting.deleted`.

**Start.** When the meeting begins, `meeting.started` fires. The plugin's sample webhook handler suggests using this moment to trigger recording or send notifications.

**During the meeting.** Arrivals produce `meeting.participant_joined` and departures produce `meeting.participant_left`.

**End.** `meeting.ended` marks the close of the meeting. The follow-up actions suggested here are processing analytics or downloading recordings.

**Recording ready.** A separate event, `recording.completed`, fires when a cloud recording finishes processing. This one is relevant to meetings made by `createScheduledMeeting`, since that method sets `auto_recording: 'cloud'`. The handler's suggested response is to download the recording, and the example points to `recording-pipeline.md` for that step.